A machine shop's assistant has one tool that simulates a cutting program for collisions and another that sends the program to the mill. The simulation is slow, so it runs in the background, and the system prompt says never to start cutting before it passes.

That instruction isn't a safeguard. With async tools on the Claude Messages API, the application answers the simulation call with a `tool_result` block whose `status` is `"running"`, and Claude (Opus 4.8 and newer models) keeps working. It can call the risky tool before the check has passed, and its reading of a tool result isn't a reliable gate.

The gate belongs in the application's own code. The handler for `send_to_mill` looks up the simulation's outcome in the shop's records and refuses to act without a pass. Deploys, payments and any other step that needs an approval or check deserve the same treatment.